**What exactly is a "Claude Desktop policy"? I've been told we need one before our HIPAA rollout of Cowork, and I can't find a toggle for it.**

It isn't a toggle. A Claude Desktop policy is a set of settings that your organization's device management tool installs on each computer. On macOS it arrives as a configuration profile, and on Windows it arrives as registry values.

When you prepare computers for Cowork (local mode), meaning Cowork sessions that run locally in Claude Desktop, under the HIPAA configuration on a Claude Enterprise plan, the policy can do three jobs. It can restrict sign-in to your organization, turn off local MCP servers and desktop extensions, and keep session content out of Cowork monitoring events.